Wedding planners use a small C# service to ask whether an outdoor ceremony needs a tent. The developer has written a weather function for Claude and wants a single call that sends the question, executes whatever Claude requests, and comes back with the final answer.

The tool runner in the C# SDK, currently in beta, handles that request/response cycle. `client.Beta.Messages.ToolRunner` takes two arguments: the `MessageCreateParams` first, then the runnable tools as a separate list.

```csharp
var client = new AnthropicClient();

var runner = client.Beta.Messages.ToolRunner(
    new MessageCreateParams
    {
        Model = Model.ClaudeOpus5_6,
        MaxTokens = 1024,
        Messages = [new BetaUserMessageParam { Content = "What's the weather at the Napa venue?" }],
    },
    [getWeatherTool]
);

Console.WriteLine(await runner.RunUntilDoneAsync());
```

Here `getWeatherTool` is a `BetaRunnableTool` defined earlier, and the model is Claude Opus 5.6. Awaiting `RunUntilDoneAsync()` drives the loop to its end.